A policy writer's laptop was replaced, and she asks the help desk to pull last month's Claude Desktop conversations down from the server.

On Claude for Government, the service holds no such copy. Claude Desktop conversation content stays on the user's device. Model requests are proxied through the Claude for Government service to the model endpoint inside the FedRAMP High boundary, and the service records only per-request metadata, not content. The help desk should look on the old laptop, in the application data directory: `%LOCALAPPDATA%\Claude-3p` on Windows, `~/Library/Application Support/Claude-3p` on macOS, or `~/.config/Claude-3p` on Linux. Code session transcripts are in `~/.claude/projects`. One exception applies: if an administrator selected categories in **Telemetry content capture** on the Config page, Claude Desktop also sends that prompt, response, and tool content to the agency's own OpenTelemetry collector, and never to Anthropic.